On a homemade dashboard for a help-desk ticket router, filtering to billing tickets hid most rows while the pass rate at the top stayed the same. The developer had precomputed the totals, and she now plans to store a separate total for each filter combination.

The hillclimb eval report makes that storage unnecessary. Every aggregate in its UI is computed at render time from `examples[].results`, the per-case results in the hillclimb state schema (v2). The `% (n/N)` figure therefore always matches the rows listed, including under split and tag filters.

Her job is to supply per-case data. Each example carries its `results`, keyed by variant id, plus an optional `split` (`"train"`, `"val"` or `"test"`) and optional `tags`:

```json
{
  "id": "t-204",
  "prompt": "I was charged twice.",
  "split": "test",
  "tags": ["billing"],
  "results": {"baseline": [{"scores": {"correct_queue": 1}}]}
}
```

Filtering to `billing` then shows a pass rate for those rows.